The Zyte Web Data plugin for Claude Code provides what its marketplace listing calls an end-to-end web scraping workflow. The Zyte API powers that workflow. It runs from schema definition, which settles what data to extract, and site exploration through to code generation, testing and deployment. One plugin therefore spans the work from the first description of the data to a deployed scraper.